# Briefing: What the INC-2028 Thread in the On-Call Kit Is and Is Not

**The repository.** The On-Call Kit (`anthropics/oncall-kit`) is Anthropic's reference implementation for running a CI on-call with Claude. In its loop, an alert fires, Claude investigates, a human decides what to do, and Claude then watches the fix land and writes down what was learned. The kit is made of playbooks, templates and a guided setup that drafts the playbooks from a team's own incident history. Its skills, markdown instruction files that each tell Claude how to do one job, refer to capabilities such as the metrics source or the pager instead of naming vendors, and a generated file, `STACK.md`, maps each capability to a connected tool. The repository is not maintained and does not accept contributions.

**What INC-2028 is.** Under `test-fixtures/corpus/threads/`, the file `INC-2028.md` holds a short incident thread whose title marks it "FICTIONAL — test fixture". It depicts a full alert lifecycle: a `runner-orphans` alert fires, an on-call engineer takes it, investigates, identifies a root cause, applies a fix and resolves the incident once metrics are back to baseline. In the story, the cause is orphaned agents after a spot reclaim, and the fix is to reap them.

**What it is not.** The thread is not an account of anything that happened. The engineer "Dan Kovac", the date 2026-06-24, the 08:10 alert time and the +14m resolution stamp are all made up, so none of them is evidence about real CI failures or real response times. The thread also does not show Claude at work: its only participants are `alerts-bot` and the fictional human engineer.